The `/hooks` command, entered inside Claude Code, opens a list of the hooks you have configured. Hooks are commands that Claude Code runs at specific lifecycle points. The list is read-only, so `/hooks` is a viewing tool and not an editor. Its practical use is checking that a newly added hook shows up. To add or change a hook, edit settings.json directly.